**Just curious about the history: I remember a Ruby gem called `anthropic` that came from a community developer. How did Anthropic's own SDK end up with that name?**

The name was a gift. @alexrudall, found on GitHub at github.com/alexrudall, built the first Anthropic Ruby SDK and donated the `anthropic` gem name, which the Anthropic SDK for Ruby now uses on RubyGems. The project's acknowledgements thank @alexrudall for three things: giving feedback, donating the name, and paving the way with that first SDK. A Gemfile line such as `gem "anthropic", "~> 2.25.0"` refers to the Anthropic SDK for Ruby, which gives Ruby applications access to the Claude API.